# Overheard at planning: an agent on Google Cloud

Two engineers are scoping an internal help bot that answers from a company wiki. They plan to pass wiki excerpts to Claude as `search_result` blocks, which pair text with a source and title for attribution.

**Priya:** We're on Google Cloud, so I assumed Managed Agents would take our excerpts.

**Tomas:** That depends on which offering we have. Claude Models on Google Cloud comes in two forms. The Anthropic managed one lists search results for both the Messages API and Managed Agents. The Google managed one lists them for the Messages API alone.

**Priya:** Ours is Google managed. Where else does Managed Agents handle them?

**Tomas:** Besides the Anthropic managed offering, there are the Claude API and Claude Platform on AWS. Those three are the list, and each covers all models.

**Priya:** Suppose we switch. I already fetch the excerpts before the question goes out. Can I attach them to the user's turn?

**Tomas:** With the Messages API you can, since it takes the blocks either in a user message or in a tool result. Managed Agents keeps only the second route, so your fetch would become a custom tool whose result carries the blocks, each with `citations.enabled` set to `true`.

**Priya:** Then I'd get the citations for my footnotes.

**Tomas:** You wouldn't. The `agent.message` events have no citations, even with that flag on every block.

**Priya:** The footnotes are the main requirement.

**Tomas:** In that case we stay where we are. The Messages API on the Google managed offering accepts your pre-fetched excerpts in the user message, and with citations enabled the text blocks that draw on them carry the references.